**`time.sleep(1)` and `return 100` inside `get_quote`**

`get_quote`, as implemented in Anthropic's customer support agent guide for the Claude API, is a placeholder with a two-statement body. `time.sleep(1)` simulates a one-second delay, and `return 100` gives the monthly premium in USD regardless of the five arguments.

```python
import time


def get_quote(make, model, year, mileage, driver_age):
    """Returns the premium per month in USD"""
    time.sleep(1)
    return 100
```

The application runs this Python function when Claude requests the tool of the same name. A developer can swap the body for a call to an HTTP endpoint or a database that supplies the quote.